`ccr_agent_proxy_provisioning_credential_rejected` is logged in the Claude Compliance API feed (GET `/v1/compliance/activities`) when an organization owner rejects a credential that a teammate submitted through a Claude Code agent proxy provisioning link. The rejection deletes the credential and its disabled rule and revokes the link. The owner is the actor, and the submitter is recorded for attribution. A related type, `ccr_agent_proxy_provisioning_link_revoked`, covers a different case, in which the owner revokes a provisioning link that is still unfilled.